**`Parsed()` and other changes in Anthropic C# SDK 13.17.0**

`Parsed()`, a structured output helper in the Anthropic C# SDK, was changed in version 13.17.0 (2026-12-03) to parse the structured output text once, as a performance improvement. That version also added two API features: the beta analytics list of projects in the new projects experience, and an error code named `organization_url_fetch_disabled`.